A desktop administrator is moving a media company's Claude Desktop 3P setup from an MDM profile to browser-based management. Working down her old settings list, she can't find where to upload the company logo or switch off claude.ai sign-in.

Those options are missing from the Enterprise Admin Console, which Anthropic hosts. Bootstrap keys are not available there, nor are settings that only make sense on the device, such as disabling claude.ai sign-in. The console also can't hold these four keys:

- `modelCatalogEnabled`
- `modelCatalogUrl`
- `deploymentDisplaySubtitle`
- `deploymentLogo`

She can mark those entries as unavailable in the console before migrating. For the catalog keys, an app managed from the console on Claude Desktop 20.10192.0 or later fetches the model catalog from Anthropic, with no way to turn that off or use a mirror.